Rui, a contractor at a small factory, needs Claude Code to talk to an equipment-monitoring box that he isn't allowed to reconfigure. The box runs an MCP server whose OAuth token endpoint, the address where Claude Code requests a token, uses `http://` on the local network. Sign-in ends with "Refusing to send credentials to non-https token endpoint".

On the v2 MCP runtime, Claude Code by default blocks that request. To connect without changing the server, Rui can start Claude Code with `MCP_SDK_GENERATION=v1`, so that the token request can go over plain HTTP, and then sign in again.

Two risks come with it. Credentials can cross the network unencrypted. A sign-in to any of his MCP servers can also continue past the issuer check, which protects against authorization server mix-up attacks. Serving the token endpoint over HTTPS is the preferable route.